"That's the expansion from insight to action we've been building toward," said Supermetrics co-CEO Mikael Thuneberg of a planned capability: monitoring performance on every channel, forming recommendations and acting inside marketer-set guardrails, instead of Claude waiting for a question. This was still a future step when Anthropic published its case study. What had recently shipped was a product that makes marketing analysis shareable and editable by clients, named Supermetrics Studio.